**Q: Our team has its own React component library. How do I get designs to use our actual buttons and cards instead of lookalikes?**

Use Claude Code's `/design-sync` command. It takes the components in a React design system's repository and publishes them to claude.ai as a Design System artifact. An artifact is a page that Claude Code publishes from your session to claude.ai, and this kind holds your components so that your designs use the real ones.

Open Claude Code in the design system's repository and run the command at the prompt. A hint, such as the design system's name, is optional:

```text
/design-sync Acme DS
```